# Design note: sandbox keys for an internal test runner (Python Agent SDK)

**Context.** The runner uses the Python Agent SDK to let Claude execute a project's test commands. Command sandboxing and network restrictions are configured programmatically with `SandboxSettings`. That type is a `TypedDict` with `total=False`, and it declares seven keys: `enabled`, `autoAllowBashIfSandboxed`, `excludedCommands`, `allowUnsandboxedCommands`, `network`, `ignoreViolations` and `enableWeakerNestedSandbox`. Keys can be omitted, but the runner spells out the ones that loosen isolation so that reviewers can see them.

**`excludedCommands` stays at `[]`.** This list of strings names commands that bypass sandbox restrictions, for example `["docker *"]`. Anything listed there runs unsandboxed automatically, with no model involvement. The test suite has no command that needs this treatment.

**`allowUnsandboxedCommands` stays `True`.** This is the default. It permits the model to request a run outside the sandbox by putting `dangerouslyDisableSandbox` in tool input. Such a request falls back to the permissions system, which is where the team wants that decision made.

**`enableWeakerNestedSandbox` stays `False`.** Turning it on gives a weaker nested sandbox, offered for compatibility. The runner has no compatibility need for it, so the default holds.

**`network` and `ignoreViolations` are left out.** Each defaults to `None`. The first would hold a `SandboxNetworkConfig`, and the second a `SandboxIgnoreViolations` that picks sandbox violations to ignore.

```python
from claude_agent_sdk import ClaudeAgentOptions

options = ClaudeAgentOptions(
    sandbox={
        "enabled": True,
        "excludedCommands": [],
        "allowUnsandboxedCommands": True,
        "enableWeakerNestedSandbox": False,
    }
)
```